A webhook-started provider deployed from anthropics/claude-quickstarts, such as `modal/` or `daytona/`, needs a queue of work to drain. That work queue is the demo's self-hosted environment, which is shared with the `cloudflare-containers/`, `cloudflare-worker/` and `vercel/` providers as well. Its declaration is a YAML file inside `managed-agents/self-hosted-sandboxes/webhook-demo/`, named `environments/webhook-demo.yaml`.